The fine-tuning process for Claude 3 Haiku in Amazon Bedrock, as Anthropic described it on July 10, 2024, begins with data. A customer prepares a set of high-quality prompt-completion pairs, meaning the ideal outputs they want Claude to provide for a given task. The fine-tuning API, then in preview, uses that data to create a custom Claude 3 Haiku. Through the Amazon Bedrock console or API, the customer tests and refines the custom model until it meets performance goals and is ready for deployment.